Yuki's setup script runs fine when she adds a shared library folder with `/add-dir`, but when she launches Claude Code with `--add-dir` for the same folder, nothing happens.

The script is registered on DirectoryAdded, the Claude Code hook event for working directories added mid-session with `/add-dir` or by an SDK client's `register_repo_root` control request. Claude Code skips this event in three cases:

* The directory is passed with the `--add-dir` startup flag. The SessionStart event, which fires once per session, covers those directories.
* The directory is added on the Workspace tab of `/permissions`.
* The directory is already a working directory, or sits inside one.

Yuki's launch matches the first case. To prepare folders supplied at startup, she also needs a SessionStart hook, while keeping DirectoryAdded for folders she adds later with `/add-dir`.